Interactive pages that Claude saves on a user's computer are called live artifacts in Claude Desktop on 3P (third-party mode), and they can come from a chat, a task, or a Code session. One boolean controls all three origins: `liveArtifactsEnabled`, labeled "Allow Live Artifacts" and introduced in version 18.57950.0. Turning it off stops Claude from creating or changing them and leaves users with just each page's saved preview, if any exists.